**When to leave input alone: skip conditions for Claude API cost levers**

Several techniques reduce input tokens on the Claude API by sending the model what the task needs and letting it fetch the rest. Each has conditions under which it saves nothing or does harm.

| Lever | What it does | Skip it when |
|---|---|---|
| Reference document behind a tool or skill | The model retrieves sections on demand, so the document is no longer in every prompt | Most calls consult most of the document, or the eval shows misses on rules the model has to look for |
| Tool search with `defer_loading` on rarely used tools | Definitions load only when needed | Schemas total less than roughly 10K tokens |
| Files API plus code execution | A large table or artifact is mounted and processed in the sandbox; only the answer enters context | There is nothing to extract or compute |
| Printing each search passage once | Removes repeats across sub-query lists in one result | Repeats are a small share of input tokens |
| `prompt-audit` subcommand of the `/claude-api` skill | Flags dated prompt text; yields a report and proposed diff | The prompt surface is small and was recently audited |

The reasons differ. A document that sits in the cached prefix is already cheap. Below the 10K mark the search step is overhead, although MCP servers pass that mark fast. A sandbox round-trip with nothing to compute only adds tokens, and container time bills hourly beyond a free allowance.

If you do deduplicate, tag each passage with the queries that returned it, keep the label that the model cites it by, and leave results from earlier turns untouched.

On Anthropic's cookbook workload, wrapping the manual in a tool matched the explicit-cache-breakpoint configuration on cost and gave back accuracy, so validate every such change against the eval.